Three people on a warehouse-inventory team have read the code that builds their assistant's Claude API requests, and each agrees the prompt is constant. The usage numbers disagree: repeated requests show no prompt cache reads.

Reading code shows what a request is meant to contain, while prompt caching matches the exact bytes that were sent. A diff of consecutive request payloads exposes the gap. It catches bugs that review tends to miss:

- serialization that is not deterministic
- a library that reorders keys or fields
- a value that changes from one request to the next but stays constant within a single request

The team should log the full JSON bodies of several requests in a row, remove the `cache_control` markers, and diff neighboring pairs. The first mismatch in the region that should be shared points at the cause.